**Reprise: a demo-building plugin on the Claude marketplace**

Reprise is a plugin listed on the Claude marketplace at claude.com/marketplace/plugins/reprise. Its tagline states its purpose in one line: "Build product tours & live sales demos." According to the listing, the plugin does two things to produce an interactive product demo: it injects demo data and it captures screens.

The listing also describes two ways to put a finished demo to use. A demo can be run live on a call, or it can be shared externally, in which case an AI-powered avatar serves as the tour guide. These descriptions are the listing's own claims about the plugin.

The tools that Reprise lists on the marketplace are easiest to remember by prefix, because each listed name belongs to one of two families. One family begins with `clone_` and includes `clone_get`, `clone_list`, `clone_path_get` and `clone_session_end`. The other family begins with `injection_`, a word that echoes the description's phrase "Inject demo data." The marketplace page presents these tools as a list of names under the heading "Tools," without a description beside each one.

Taken together, the Reprise listing answers three questions. It says what the plugin is for (product tours and live sales demos), how the demos are made (injected data and captured screens), and where they can go afterward (a live call, or external sharing with the avatar guide).